Keeping agent workloads out of reach of the host operating system itself, so that it can neither inspect them nor tamper with them, is the goal that Anthropic's Zero Trust guide for AI agents sets for its highest level of resource boundaries. The means it lists are attestation to confirm the execution environment's integrity, microVMs built on lightweight hypervisors, and technologies such as Intel TDX or AMD SEV. Together they form hardware isolation with confidential computing, the Advanced-tier capability, which is aspirational for most organizations and a baseline for high-risk deployments or stringent regulatory requirements.